**Ask instead of guessing when classifying an instrument field**

A column in an instrument file might hold a raw reading or a calculated value, and another might record either a device setting or an environmental condition. When Claude cannot tell where such a field belongs in Allotrope Simple Model (ASM) output, the prescribed path is to consult `references/field_classification_guide.md`. If the guide does not settle the question, Claude is to check with the user and not guess. This rule comes from the `instrument-data-to-allotrope` skill in Anthropic's anthropics/knowledge-work-plugins repository.